Two days before shipping a webinar registration feature, Aiko notices that a field name in her code came from notes she wrote months ago. She isn't sure Zoom still calls it that.

The preflight runbook of the `general` skill in the Zoom plugin for Claude warns about this case: Zoom SDK and API names can drift by version. It asks for two things. First, validate current names against the docs or raw-docs before release. The runbook lists https://developers.zoom.us/ among its official docs, and it names raw docs in the repo at `raw-docs/developers.zoom.us/docs/` and `raw-docs/marketplacefront.zoom.us/sdk/`. Second, document fallback behavior for when API names or fields drift between versions.

Aiko compares her field name with the current documentation, then writes down what her feature does if that field arrives under a different name.